`start`, the default entry skill of the partner-built Zoom plugin in anthropics/knowledge-work-plugins, gives Claude an order of work. Claude is told to classify a request by job-to-be-done, meaning what the user wants to accomplish, and not by product name alone. It is then to route the request into the right implementation skill within the plugin. Product-specific Zoom references are to be pulled in only after that route is clear.